A C# desktop app for architects sends notes to a Claude agent as text blocks. Each block's initializer states that it is text, and on version 13 of the C# SDK (API version `2026-10-21`) the enum on that line is gone.

In v13 the constructor fills in a required property that has only one possible value, so the developer deletes `Type`. A class left with one required property also gains a constructor that takes it, and a class left with none is built with empty parentheses. These classes are beta:

```csharp
// Before
new BetaManagedAgentsTextBlock
{
    Type = BetaManagedAgentsTextBlockType.Text,
    Text = "Hello Claude!",
};

// After, either form
new BetaManagedAgentsTextBlock { Text = "Hello Claude!" };
new BetaManagedAgentsTextBlock("Hello Claude!");

// No required properties left
new BetaManagedAgentsAlwaysAllowPolicy();
```